An IT administrator named Marcus gets a message from a lab manager who wants to ask Claude about the lab's purchasing in ordinary sentences. Before he agrees, Marcus has two questions: whose records would Claude draw on, and whose access rights would apply?

The Zip plugin in the Claude Marketplace addresses both. It connects Claude to a user's account in Zip, a procurement platform, so that Claude can answer procurement questions in plain language. According to the plugin's listing, it does this "using your own data and your own Zip permissions." For the lab manager, that means the connection is to her Zip account, the answers come from her data, and the permissions in effect are the ones she holds in Zip. She can phrase a question the way she would put it to a coworker.